Each handoff between models leaves a trace in a Claude API response when the beta `fallbacks` parameter rescues a refused request. If `claude-fable-5-2` runs and declines and `claude-opus-4-8` continues, the content list records the pair, and this Python code collects it:

```python
switches = [
    (block.from_.model, block.to.model)
    for block in response.content
    if block.type == "fallback"
]
```

Note the trailing underscore in `from_`. An empty list does not prove that the original model answered, because a sticky turn has no such record. The record is the `fallback` block, and every model that ran and declined the turn produces one.